Most of one connector's tool calls are marked as neither reading nor writing, and the developer who maintains the internal usage report suspects a bug in his export. The data comes from the Claude API's Get Connector Usage endpoint (`GET /v1/organizations/analytics/connectors`), offered on the Claude Enterprise plan to API keys with the `read:analytics` scope, and unclassified calls are common there.

A call is counted in `read_call_count` or `write_call_count` only when it has a trusted read-only annotation. That annotation is optional in the MCP (Model Context Protocol) spec, and it is discarded when connector access controls are active. Calls without a trusted one land in `unclassified_call_count`. The field shows how much of the day's classified activity the read/write split actually covers, so he should print it next to the other two counts. A large value means that the read-versus-write comparison describes only part of the connector's calls.